Amara switched the helper working on her deployment scripts so that it would ask before changing files. Its status bar reads Manual, yet edits keep landing without a prompt.

The lead's mode is overriding it. In Claude Code's agent teams (experimental, enabled with `CLAUDE_CODE_EXPERIMENTAL_AGENT_TEAMS=1`), the lead is the main session that spawns teammates. An in-process teammate, one viewed through the agent panel, that isn't in plan mode runs in the lead's permission mode while the lead is in `acceptEdits`, `auto`, or `bypassPermissions` mode. Switching the teammate to Manual doesn't change that, even when its status bar shows Manual.

To have it ask before editing, Amara presses Enter on the `main` row in the agent panel and switches the lead to Manual mode too. The lead then asks as well, as does any other teammate in Manual mode.